The `id` of a Claude Academy enrollment, such as `acen_01HXYZABCDEFGH`, stays the same when the enrollment changes. A Claude Enterprise organization reading enrollments through the Admin API can use it to match a newly read record with one read earlier. This matters when listing with the `updated_at_gte` filter, which selects enrollments changed since a timestamp, because that filter can also return enrollments that haven't changed.